**My Claude Code session is in one repo, but I need Claude to read files in a sibling folder. Will it also pick up that folder's `.claude/` setup?**

Use `/add-dir <path>` to add the folder as another working directory for file access. You don't have to type the full path: enter part of it, and Claude Code shows matching directory suggestions that you accept with `Tab`.

```
/add-dir ../shared-lib
```

Don't count on the configuration coming along, though. Claude Code doesn't discover most `.claude/` configuration from a directory added this way. Location matters too, since most network paths, such as `\\server\share`, can't be added with `/add-dir`.